# One connection, from approval to relinking: a timeline

This timeline follows Northwind, a customer that links a developer's app through Linked billing, the beta Claude Platform OAuth feature that bills an app's Claude API usage to the customer's organization.

**March 3.** Priya, an Admin, approves the app. The app's back end then exchanges the code from the approval, and that exchange triggers Anthropic's linking email. Without the exchange, no email would go out.

**April 20.** Spend reaches 80 percent of the app's cap, and Anthropic emails Northwind's Admin and Billing members. A second email would follow at the cap. A $0 USD cap produces neither.

**May 15.** Priya leaves the company. The app keeps working, because the connection belongs to Northwind's whole Claude organization and not to the approver.

**June 9.** Marco, who holds the Billing role, opens Linked platforms (https://platform.claude.com/keys/linked-platforms) in the Claude Console and reads the app's cost for the month. He clicks the app and adjusts its cap with **Edit spend cap**.

**July 1.** Marco clicks the app, then **Unlink**, and confirms in the dialog box. The resulting email doesn't name him. Like the linking email, it links to the Linked platforms page.

**July 2.** On the developer's User profiles page, Northwind's profile reads **Unlinked**.

**August 12.** Northwind changes its mind, and the developer links it again using that same profile.

The emails in this timeline are the normal case. Some organizations receive none at all, and Anthropic doesn't guarantee sending or delivery.